**Tail size in keep-tail compaction**

Tail size, meaning the number of recent turns left unsummarized, determines how much space keep-tail compaction recovers on the Claude API (beta, header `compact-2026-09-04`). Older turns shrink into a summary block, but each kept turn goes back to Claude at its full length. Keeping more turns preserves more exact wording and frees less room; keeping fewer does the reverse. The developer sets this balance by choosing where to cut the history, since no parameter sets it.